To get consistent responses from a persona that Claude plays, start by stating who the character is and what personality it has. That definition acts as a strong base for the answers that follow, helping Claude remain in character. Developers using the Claude API for role-based applications, such as a company chatbot, put this definition of role and personality in the system prompt.